**Q: The session is at `requires_action`, so it isn't busy. Good moment to define an outcome, right?**

No. In a Claude Managed Agents session (beta, header `managed-agents-2026-04-01`) with async tools, a `user.define_outcome` event sent at `requires_action` gets a 400 error.

The `running` state behaves differently. If you send `user.define_outcome` while the session is `running`, the event waits until the turn ends. An outcome evaluation waits for the end of the turn in the same way.

So check the session's state before you send the event. At `requires_action`, hold it back. While the session is `running`, you can send it, but expect it to wait for the turn to end.